Calling Claude through Amazon Bedrock's `InvokeModel` API means using the `bedrock-runtime` endpoint, and in the Anthropic C# SDK the client for it is `AnthropicBedrockClient`, given explicit credentials or `AnthropicBedrockCredentialsHelper.FromEnv()`. An application that targets the `bedrock-mantle` endpoint needs a different class, `AnthropicBedrockMantleClient`, which you can configure by passing an optional `MantleAwsClientOptions` object. Either way, the NuGet package to install is `Anthropic.Bedrock`.